**Releasing a session after idle time**

To have an on-demand runner give up its Claude Code session after, say, 30 idle minutes and exit with code 0, the `spawn-runner` hook adds a flag to each runner it launches in the self-hosted environment (a Team and Enterprise public beta). Unpushed work is lost, although the session itself resumes when the user sends another message, and a session can be held for processes it left running. The flag is `--release-idle-session-min`:

```bash
--release-idle-session-min 30
```